For teams comparing writing quality across Claude models, feedback from early testers offers two reference points. Writing similar in clarity to Claude Opus 5.5's, and rated higher than Claude Fable 5.1's, is what those testers reported for Claude Fable 5.2. The comparison with Claude Opus 5.5 concerns clarity in particular, and both judgments reflect the ratings of early testers.